**With `tool_choice` set to `any`, Claude picked `wait` rather than one of my tools. Is that allowed?**

It is. For async tools on the Claude Messages API you declare a wait tool in `tools`, which Claude calls when it has nothing to do until a running call's result arrives. That entry counts as one of the request's tools like any other, so a `tool_choice` of `any` can select it. A `tool_choice` of `tool` can also name it, or name one of your own tools if that's the call you need.

Forcing tool use with async tools is supported only where the model and the thinking setting allow forced tool use in the first place.